**Why limits run down faster with several tasks going**

An account's rate limits get used up more quickly when several tasks run side by side than when a single task runs alone, and the increase is proportionate. This applies to Claude Code cloud sessions, the sessions that Claude Code runs on cloud infrastructure: every task started in parallel adds to consumption. Someone who launches many cloud tasks together should expect less room for other Claude and Claude Code usage, since there is one shared set of rate limits per account.